**Decision Guide: Which Fix Does an Agent Battle Problem Need?**

Agent Battle is Anthropic's workshop in which a cloud-run Claude Managed Agent controls a Minecraft bot on your machine. The bot dials out to the event server, and the agent reaches it over that same connection, with no tunnels and nothing on your machine exposed to the internet. Match the symptom below to its remedy.

**You see "bot is not connected to the relay."** The bot has lost its connection to the event server. Wait first, because it reconnects automatically within seconds. Run `./setup.sh --restart` only if the message persists.

**The host has announced a new server URL.** The event server URL and world seed live in `.env.event`, which `setup.sh` reads automatically. A `git pull` brings in the new address, and `export EVENT_URL=...` overrides it.

**The browser says "Cannot GET /view."** A stale bot left by an earlier clone is holding port 8088. Use `./setup.sh --restart`, or `/cwc-fix` in Claude Code.

**The viewer is blank blue underground.** This is prismarine-viewer issue #250: the viewer does not render y<0. Running `npm install` applies a postinstall patch. If your `node_modules` is old, apply the patch by hand and then hard-refresh with Cmd-Shift-R:

```bash
(cd bot && node patch-viewer.cjs) && ./setup.sh --restart
```

The HUD overlay keeps working regardless of this bug.

**Something else broke.** Type `/cwc-fix` in Claude Code. The README also offers what it calls "the blunt instrument":

```bash
./setup.sh --restart && rm -f .agent_cache.json
```